**Overriding `effortLevel` for a session**

The `effortLevel` setting in Claude Code holds a default effort level, meaning how much a model reasons, and two per-session controls outrank it. The `--effort` flag takes precedence over the setting for one session. The `CLAUDE_CODE_EFFORT_LEVEL` environment variable takes precedence over both the flag and the setting. With all three present, the environment variable decides.